A developer who prefers not to store an Anthropic API key in a project file can still run the Rust MCP (Model Context Protocol) client from the 2026-07-28 tutorial: exporting the key as an environment variable in the shell is enough. The variable is named `ANTHROPIC_API_KEY`. The other route is to write that same variable into a `.env` file, which the client loads only if it is present. In both cases the key needs to stay secure.